"I only changed one thing, so why is the other setting gone?" The complaint comes from an operator of a Rust command-line utility that edits records stored on Claude Platform. Flags the operator skips become `None`, and the utility has been sending those as explicit blanks.

In Anthropic's Rust SDK (in beta), the caller decides what `None` means when an `Option` is passed to the setter of a nullable field, meaning a field that accepts `null`. Import `anthropic::OptionExt` and call one of two methods on the `Option`:

- `.or_unset()` leaves the field out of the request when the value is `None`.
- `.or_null()` sends `null` when the value is `None`, which often clears a stored value.

Skipped flags should use `.or_unset()`. Keep `.or_null()` for a deliberate command that wipes the setting.